How much downtime should a parking-garage operator announce for its permit-renewal agent? The operations team treats every server update alike, with a banner and a full backup, and wonders whether that is always necessary.

With self-hosted Claude Managed Agents, it depends on which part of the release number moves. In a patch release only the third number differs, and there is no migration, meaning no change to the database schema. The team can then omit the backup and the release-specific "From" changes, and on Kubernetes it can keep its servers running.

Going to 0.20.0 from an earlier release is the heavier case. That upgrade includes a schema migration that can't be undone, and the server is unavailable during the switch, so the team plans a maintenance window. Rolling back afterward might mean restoring a backup and losing later writes.